**We never write a prompt ourselves; our customers do. One product is a model gateway, the other an agent builder. Does that keep us out of the promptable category?**

It puts you in it. Claude Platform classifies an offering as promptable or non-promptable by what end customers can do, and both products are typical promptable offerings. With a model gateway or resold API access, end customers send their own prompts, and Claude's responses are passed through to them. With an agent or app builder, end customers write instructions for agents of their own and get back whatever those agents produce. In each case the prompts or instructions come from the end customer.